Every Monday, Gabriel, a regional retail manager, copies each store's weekly sales from its dashboard into a shared sheet. He tried writing the steps out for Claude and gave up, since the routine is easier to show than to describe.

A skill is a set of saved instructions that lets Claude repeat a workflow the way he does it. In the Claude desktop app he can record one instead of writing it:

1. Start the recording from the plus menu in the message box.
2. Do the task once, saying what he is doing as he goes.
3. Choose Done, review the skill that Claude proposes, and save it.

The skill is then available in Claude whenever that work comes up. While recording, he must not type passwords or secrets, or show sensitive information or private conversations.